**Programmatic control points to the Agent SDK**

An agent that runs as a batch job, powers an internal tool, lives inside your own backend, or operates in a regulated environment where the infrastructure must be yours has one underlying requirement, which is programmatic control. Claude Managed Agents, which comes with hosting, sessions and a UI, is the first option to check for customer-facing chat instead. When control is the priority, choose the Claude Agent SDK.